**Q: I assumed the question and the stored text get embedded with identical arguments in the Claude Cookbook's Pinecone RAG notebook. Should I copy my upload call for the question too?**

Keep the model and change `input_type`. In the Python recipe "Retrieval-augmented generation using Pinecone" (Claude Cookbook, February 18, 2024), both sides use Voyage AI's voyage-2 embedding model through the `embed` method. Product descriptions that get stored in the Pinecone index are embedded with `input_type="document"`, while the user's question is embedded with `input_type="query"`.

```python
vo = voyageai.Client(api_key=VOYAGE_API_KEY)

# product descriptions being stored
res = vo.embed(descriptions_batch, model="voyage-2", input_type="document")

# the user's question
question_embed = vo.embed([USER_QUESTION], model="voyage-2", input_type="query")
```

The question is wrapped in a list, `[USER_QUESTION]`, even though it is a single string.